**Q: With TwinMind connected, Claude only shows action items from one meeting at a time, right?**

No, the scope is wider than one meeting. TwinMind, an AI meeting memory app that transcribes meetings, has a connector that lets Claude retrieve tasks and action items. Its Claude marketplace listing says Claude can "surface what was assigned to you across all your meetings." If you picked up one task in a planning call and another in a later review, and TwinMind captured both meetings, Claude can bring up both assignments when you ask what was assigned to you.